The rate limit for Claude Mythos 5.2 is a combined one, shared among three models: Claude Mythos 5.2, Claude Mythos 5.1, and Claude Mythos 5. Claude Fable 5.2 is arranged differently. It doesn't join the combined limit that covers Claude Fable 5.1 and Claude Fable 5, and instead has a limit that belongs to it alone. The two 5.2 models match in capabilities and request rules, but not in this pooling.